**Chat and Chat + Claude Code seats**

Chat and Chat + Claude Code are a pair of legacy seat types found on some usage-based Claude Enterprise plans, and each has its own pricing. New Enterprise contracts can no longer include them. They exist only in organizations that were provisioned with these seats before the transition to the single Enterprise seat, the one seat type that newly signed contracts use.